Two colleagues at a marketing agency keep getting uneven results from Claude. They have been trading tips copied from forums and would like a structured way to learn. One of them is a developer, and the other spends most of the day in spreadsheets.

The skill they need is prompt engineering, the practice of writing prompts that get good results from Claude. An evaluation answer in the Claude Cookbook guide "Retrieval augmented generation" (July 2, 2024) named the two recommended ways to learn it at that time. The first was the GitHub prompting tutorial, described as example-filled. The second was the Google Sheets prompting tutorial, described as a lighter-weight version.

The developer, who wants many examples, would pick the GitHub tutorial. The colleague who prefers a shorter path in a familiar tool would start with the Google Sheets tutorial.